# How to build a first plan with the Law Student `study-plan` skill

These steps describe a first run of `/law-student:study-plan`, a skill in the Law Student plugin of anthropics/claude-for-legal. With no plan on file the skill defaults to `--build`.

1. **Name the goal.** The opening question offers three choices. For the bar exam, the skill confirms the bar date in your practice profile, or asks for it if none was captured. For a specific law school exam or set of finals, it asks for the class, date and format. For a general semester cadence, the term-end date becomes the anchor.
2. **Answer the inputs one by one.** Claude is told to ask and wait instead of bundling questions. The inputs are exam date, subjects, strongest subjects, weakest subjects, realistic weekly hours, life context, study methods and days off.
3. **Check the subject list.** Bar subjects come from the NCBE subject outline for your format (NextGen, traditional UBE or state-specific), and class subjects come from the syllabus. You are asked whether to add or drop any. Weak subjects get the most sessions, and strong ones are reviewed without heavy drilling.
4. **Pick methods that you will really use.** The options are MBE practice, essays, flashcards, outlining, drilling and re-reading, and the schedule leans toward your picks.
5. **Choose rest days.** The skill's view is that plans scheduling 7 of 7 days fail in week 3.
6. **Confirm the summary.** Claude is to describe the plan in prose and adjust it to your answer before writing anything.

The build then writes `study-plan.yaml` with the phase structure and two weeks of daily schedule. Once that plan exists, the default becomes `--update`, which re-reads `session_history`, revises subject priorities and `weekly_hours`, and schedules the next stretch of days.